A growing review queue and under-reviewed code in production are the two possible results when AI agents multiply code output while the security team remains sized for what humans write. For a regulated organization neither is acceptable, so security and policy checks must run as fast as the agents do. This argument illustrates how the bottleneck moves away from writing code in "The AI-native SDLC playbook", Anthropic's guide to the software development lifecycle dated August 21, 2026.